A hobbyist-turned-founder has a beekeeping app whose agent diagnoses hive problems from inspection notes. She already creates sessions in Python and wants to know what to add so that one diagnosis stops starting new work at about $1.25.

The addition is a session budget, the hard spend ceiling of Claude Managed Agents (beta, header `managed-agents-2026-04-01`). It travels as `budget`, alongside `agent` and `environment_id`:

```python
session = client.beta.sessions.create(
    agent=agent.id,
    environment_id=environment.id,
    budget={
        "type": "limit",
        "max_list_cost": {"amount": "125", "currency": "USD"},
    },
)
print(session.id, session.budget.max_list_cost.amount)  # sesn_01... 125
```

The object has two fields. `type` is always `"limit"`. `max_list_cost` holds the cap: `amount` is a whole number of cents in a string, and `currency` is an uppercase ISO-4217 code, of which `USD` is the only one supported. The budget has to be supplied in this creation call, because an unbudgeted session cannot gain one afterward.